**Structured output from a plain JSON schema in TypeScript**

Structured JSON from Claude can be described with an ordinary JSON Schema object, with no Zod or Standard Schema library involved. In the Anthropic TypeScript SDK, you write the object literal with `as const` at the end and call `client.messages.parse()`, the non-beta method. What connects the two is `jsonSchemaOutputFormat(schema)`, imported from `@anthropic-ai/sdk/helpers/json-schema` and placed in `output_config.format`. Look for the result in `message.parsed_output`.

```ts
import Anthropic from '@anthropic-ai/sdk';
import { jsonSchemaOutputFormat } from '@anthropic-ai/sdk/helpers/json-schema';

const schema = {
  type: 'object',
  properties: { primes: { type: 'array', items: { type: 'number' } } },
  required: ['primes'],
} as const;

const client = new Anthropic();
const message = await client.messages.parse({
  model: 'claude-sonnet-5-6',
  max_tokens: 1024,
  messages: [{ role: 'user', content: 'What are the first 3 prime numbers?' }],
  output_config: { format: jsonSchemaOutputFormat(schema) },
});

const result = message.parsed_output;
```